**A thread in my Claude Code project says "Unable to access your repository". That has to be a permissions problem, right?**

Not necessarily. In Claude Code Projects (public beta), a thread, which is the session Claude starts for a task, reports "Unable to access your repository" when its clone fails. A clone can fail in three ways: GitHub rejected it, the repository wasn't found under the name the project has for it, or the branch the thread was asked to start from doesn't exist. So check the repository name and the starting branch along with your GitHub access. After you fix the cause, ask Claude in the project conversation to start a new thread for that work.